**Splitting setup from iteration in a long Claude build**

A developer building a recipe-planning web app hands Claude a feature list too large for one context window, the amount of conversation the model can hold at once. She sends the same instruction, "build the next feature," at the start of every window. The first session jumps into code with no tests or scripts, and later sessions have nothing to measure against.

Anthropic's prompting guidance for current Claude models recommends a different prompt for the very first context window. That opening prompt asks Claude to set up a framework by writing tests and creating setup scripts. Every later window gets a prompt that has Claude iterate on a todo-list. For the recipe app, session one produces the tests and scripts, and sessions two onward work through items such as shopping lists and meal calendars.